**Q: My understanding is that Jentic can also weigh several APIs against each other, beyond simply finding them. Correct?**

That's correct. Jentic's listing in the Claude marketplace names comparing options as one of its uses, alongside finding an API by use case. The example prompt it gives is "Compare geocoding APIs on rate limits, auth, and free tier." That request picks a category, geocoding (converting between addresses and map coordinates), and three criteria: rate limits, which cap request volume; auth, which is how a caller authenticates; and the free tier, the usage available at no charge. The prompt is typed in plain language inside Claude.